Among the features that Claude for Foundation Models leaves out are beta headers. The Swift package, which brings Claude into Apple's Foundation Models framework, exposes only those Messages API capabilities that Apple's provider protocol can express, and the protocol cannot represent beta headers. The package itself has beta status and its APIs might change during the beta, but that status does not give an app a way to send beta headers to the Claude API.